Harvest season added new farms to an agritech cooperative, and its Python report of Claude spend for selected farm codes started failing with `400` when the list reached 26 codes.

The codes are project tag values in the Usage and Cost Analytics API, where reports by project and project tag are in beta (header `analytics-usage-cost-2026-08-24`). A request that filters by more than 20 tag values in total is rejected, and the fix is to send fewer values in each request:

```python
batches = [farm_codes[i:i + 20] for i in range(0, len(farm_codes), 20)]
```

Each batch becomes the filter of its own request.

A second size problem also produces `400`: breaking a limit on grouping by project or project tag. In that case the error message states the limit, so the developer should log the message and change the request to fit it.